Four colleagues tell Henrik that his Claude Code mod's "tests done" alert never arrives. He needs to find out why for each of them.

`$.ui.notify`, the mods API call that sends a notification from the user's terminal, resolves to `{ isSent: false, reason }` when it doesn't send. He can print `reason` with `$.ui.log` and compare:

- `disabled`: the user set `preferredNotifChannel` to `notifications_disabled`.
- `no-channel`: the setting is `auto`, and their terminal has no notification Claude Code can send.
- `refused`: another mod's hook on `ui.notify` answered in Claude Code's place without sending.
- `no-surface`: the session has no terminal, as in a `-p` run, the Agent SDK, the desktop app, the VS Code extension or a cloud session.

`no-surface` is also the answer to a call made before the session starts, while the mod is loading, and to a call made while Claude Code is exiting.